**Q: My loop skips saving Claude's reply when it doesn't seem useful, then appends the next async tool result. Harmless for prompt caching, right, since I only ever append?**

Not always. On the Claude Messages API, a late result (an async tool result delivered later in the conversation) goes at the end of `messages`, so it usually changes nothing that is already cached. A response that you leave out is one of the exceptions, and an empty response is another. After either one, a late result can invalidate the prompt cache from the previous result on.

Skipping replies puts your loop in the first of those cases. When a cache miss follows a late result, check whether the response before it was empty or omitted. A response that ended at a `compaction` block can cause invalidation as well.